"If developers ship more, won't we break more?" A chief financial officer puts this question to the head of engineering during a budget review for AI coding tools. One data point comes from Anthropic's "The enterprise guide to securing coding agents," dated November 23, 2026. According to the guide, after standardizing on Claude Code across its engineering organization, Salesforce reported 79% more pull requests merged per developer and 5% fewer total incidents. A pull request is a proposed code change submitted for merging, so the first number tracks output and the second tracks things going wrong. The head of engineering can cite both figures as what Salesforce itself reported about its own organization. The guide adds that as agents do more, leaders must still mitigate risks like prompt injection and privilege abuse with layered controls.